Entries in `allowed_domains` and `blocked_domains`, the domain filter fields on Claude API server tools that access the web, are written without the HTTP or HTTPS scheme: `example.com` is right and `https://example.com` is not. An entry includes its subdomains automatically, so `example.com` also covers `docs.example.com`. Listing a specific subdomain narrows the match: `docs.example.com` applies to that subdomain alone, leaving out `example.com` and `api.example.com`.